**Q: I admin Claude Tag for our Slack. People kept missing the settings confirmation cards, and I'm nervous about adding channel managers. Anything change?**

The Claude Code 2.1.295 changelog recorded Claude Tag changes on both points. The settings confirmation cards that Claude posts in a Slack channel now stay open for 30 minutes, up from 10, which gives people three times as long to respond. As for channel managers, adding one can move that member to Custom roles, and the move can remove their other access. Claude Tag admin settings now show a confirmation before that happens, so read it with the member's existing access in mind.